Getting the words of a lecture, an interview, a podcast or a voice note as text is a transcription task, and so is doing the same for a YouTube video, a meeting or call recording, or a file of the user's own. In VideoDB, a plugin listed in the Claude marketplace, these requests are the stated use of the skill named `transcribe-video`, which works on both video and audio files.